Most of Noor's research group works in chat on claude.ai, while she built their plotting skill in Claude Code. She wonders whether the Python script inside it travels along. A custom skill is a folder with a `SKILL.md` file of instructions, plus optional scripts that Claude runs while following them.

In chat on claude.ai, the skill's whole folder, scripts included, is copied into the code execution sandbox. For that reason, a script's path in `SKILL.md` should stay readable relative to `SKILL.md`, such as `scripts/render.py`. Noor keeps the `${CLAUDE_SKILL_DIR}` placeholder too, which Claude Code and Cowork replace with the skill's folder at load time:

```markdown
Draw the plot with the script at `scripts/render.py`:
`python3 ${CLAUDE_SKILL_DIR}/scripts/render.py`
```

The script must be in a language that the code-execution environment provides.